**Q: We're an Azure shop. What does the workflow look like for running the Claude Security plugin's GitHub Action on Microsoft Foundry?**

Add `id-token: write` to the workflow's `permissions`, sign in with an `azure/login@v2` step, and give the action four Foundry inputs. The login step reads the IDs of a Microsoft Entra application from the variables `AZURE_CLIENT_ID` and `AZURE_TENANT_ID`, and it sets `allow-no-subscriptions: true`. On the action, `use_foundry: "true"` selects the provider and `foundry_resource` takes your Foundry resource's name, while the two default model inputs name Claude Sonnet 5 and Claude Opus 4.8.

```yaml
      - uses: azure/login@v2
        if: github.event.pull_request.head.repo.full_name == github.repository || !github.event.pull_request
        with:
          client-id: ${{ vars.AZURE_CLIENT_ID }}
          tenant-id: ${{ vars.AZURE_TENANT_ID }}
          allow-no-subscriptions: true

      - id: claude-security
        uses: anthropics/claude-plugins-official/plugins/claude-security
        with:
          use_foundry: "true"
          foundry_resource: your-resource-name
          default_sonnet_model: claude-sonnet-5
          default_opus_model: claude-opus-4-8
```